The definition of "meets the target" is part of rule 1, the rule on the wait and the percentile, in a measured latency search of a Claude API workload. It applies only where a latency target exists, and it is written before the first comparison. One example definition requires the point estimate to be under the target in every pass. A pass runs a set of configurations (combinations of model, effort and thinking) over the same tasks, interleaved, with the baseline included.